**Oops. A job running through my connector popped up a form in my claude.ai chat and I closed it without answering. Is the job dead now?**

No, it's still waiting. The job is an MCP task, long work that the connector's MCP server runs itself. In a claude.ai chat or a Claude Code cloud session, the task keeps waiting if the form closes before you answer or if the permission prompt is denied. Ask Claude to show the question again. Select **Allow** if a permission prompt appears, then answer in the form that opens. If Claude instead reports that the question cancelled the MCP task, start the task again from an interactive Claude Code terminal session.